**Custom connectors and Claude plans**

Custom connectors let Claude connect to a Model Context Protocol (MCP) server through a URL that the user adds under **Settings**, **Connectors**, **Add custom connector**. Developers use them to test MCP Apps, which are interactive UIs served by MCP servers. They are available on all Claude plans. The Free plan carries a limit: it allows only one custom connector.